**Q: Reviewing a pull request that upgrades us from Claude Opus 4.1 to Claude Opus 5.6. What should I check around the text editor tool?**

Confirm that both the type and the name changed. Claude Opus 5.6 accepts only `text_editor_20250728`, and that version is declared with the name `str_replace_based_edit_tool`. In Python:

```python
# Before
tools = [{"type": "text_editor_20250124", "name": "str_replace_editor"}]

# After
tools = [{"type": "text_editor_20250728", "name": "str_replace_based_edit_tool"}]
```

Next, make sure that the pull request removes any code that uses the `undo_edit` command. If the project also declares `code_execution_20250522`, suggest an upgrade to `code_execution_20260521`. That last item is worth considering, while the text editor change is required.